With streaming on and failures limited to long replies, a self-hosted Claude Managed Agents operator has a preferred fix and a fallback. The fallback, turning off streaming, is for gateways whose behavior the operator can't change, and it is possible only with the `gateway` provider. The preferred fix happens in the model gateway itself, which should stop holding back the streamed reply. In practice, that means turning off the gateway's buffering.